**Q: My understanding is that the link-review command in claude-cookbooks sorts links into three buckets and keeps things short when nothing is wrong. Do I have that correct?**

Yes on both counts. The "Report Format" part of `.claude/commands/link-review.md` in anthropics/claude-cookbooks asks Claude for a clear summary with three categories, each marked by a symbol:

- ✅ covers valid and well-formed links.
- ⚠️ covers links that might need attention, and the example given is HTTP instead of HTTPS.
- ❌ covers broken or problematic links that must be fixed.

The wording separates the last two by urgency: a ⚠️ link might need attention, while a ❌ link must be fixed. For a clean result the instruction reads, "If all links look good, provide a brief confirmation."